A platform lead at a logistics company buys model capacity through Amazon Bedrock. Forty developers want to use Claude Code, and she wants one service in the middle that handles company logins, limits which teams reach which models, and reports usage to her dashboards.

Claude apps gateway is built for this job. It is a self-hosted service that sits between the developers' Claude Code clients and the organization's model provider. It lets an organization run Claude Code through Amazon Bedrock, Claude Platform on AWS, Google Cloud, or Microsoft Foundry. Developers get single sign-on (SSO) through the corporate identity provider, model access is granted per group, and usage telemetry leaves in OpenTelemetry Protocol (OTLP) format.

Her team runs the gateway in its own infrastructure, on the private network, with Amazon Bedrock as the upstream, which is the provider that the gateway forwards inference to.